A novelist revises her character notes in a Google Doc most days. She opens a new Claude chat for each scene and reattaches the notes every time, since an earlier attachment never shows her latest changes.

A private Claude project fits better. Using the Google Drive connector, she can add the notes to the project's knowledge: in the **Files** or **Context** section she selects **Add** or **+**, then **Drive**, and picks the document. The file is then available to Claude in every chat in that project, and its content refreshes from Drive periodically when she opens the project.

A file added to a single chat behaves differently, because it stays a copy made when it was picked. The project refresh is periodic, so an edit she made moments ago may not be there yet. Only private projects accept Drive files.